Over three nights, a moving company's checker saw one control's sign-off absent, then a `not_evaluated` status, then absent again. The developer asks whether that makes two in a row, and whether a colleague must look.

It does make two. In the daily Security posture check for the Claude Compliance API, a row 10 placeholder stands in for an Activity Feed activity missing behind an attestation that the Security posture endpoint showed. It resolves when two runs in a row do not show the attestation. A `not_evaluated` run, like a run that did not read the organization, neither counts toward the pair nor restarts it.

Flag the resolution for review unless one of these holds:

- a newer stored activity for the control explains it;
- an unresolved row 10 mismatch for the control explains it;
- both runs show `descriptive`.